To refine a result showing in a live app inside a Claude chat, or to modify it or move to another context, a user writes what they want in the conversation input, and Claude can update the interface to match. Two conditions apply. The action has to be one the developer of the connector made available, since Claude can take no others, and it goes through the same user approval as actions from any other connector. This is how Claude works on an open interactive connector.